An administrator can make Claude Code refuse `--mcp-config`, `--agents`, `--plugin-url` and `--plugin-dir` when it launches. In a cloud session the result isn't a rejection; the session still starts, and the `--mcp-config` servers delivered by the server are ignored, apart from certain exceptions. This control, available since Claude Code v2.1.193 and read only from managed settings, is `disableSideloadFlags`.